**How to turn on the built-in browser in Claude Desktop on third-party (3P)**

These steps are for admins of Claude Desktop on third-party (3P), the form of the desktop app in which model inference goes through a provider that your organization configures. The built-in browser is off by default, so it stays unavailable until you enable it by one of two routes.

**Route 1: managed configuration**

1. Open your managed configuration for Claude Desktop.
2. Set `builtinBrowserEnabled` to `true`.
3. Restart Claude Desktop. The restart is part of this route, and it follows the change to the setting.

**Route 2: Enterprise Admin Console**

If you manage the app in the Enterprise Admin Console, you can turn the built-in browser on from there instead. This route applies only when the app is managed in that console.

**What appears afterward**

Once the feature is on, Claude Desktop adds a Browser pane. People use this pane to sign in to sites.

**Limiting where Claude can go**

Enabling the browser is not the only control an admin holds. Admins can also choose which sites Claude may open in the built-in browser. That gives an admin two decisions to make: whether the browser is on at all, and which sites Claude may open once it is.